A modeler building a segment forecast wants more detail than the headline announcement gives, ideally in a spreadsheet. The earnings-analysis skill in the earnings-reviewer plugin of Anthropic's financial-services repository lists two supplemental materials, which Claude gathers if they are available.

One is the investor presentation, a PDF of the slides management presented during the earnings call. It is often posted on the investor relations site alongside the press release, usually titled "Q[X] [Year] Earnings Presentation" or "Investor Presentation". The other is a supplemental data file. Some companies provide this as an Excel file with detailed metrics, under names such as "Supplemental Financial Information" or "Investor Data Sheet". Neither is required, unlike the press release, filing and transcript.